**`N cases × R reps × C`**

`N cases × R reps × C` gives the projected cost of a full eval run for a Claude-powered app. N is the number of cases, R is the number of repetitions per case, and C is the cost of one case. C comes from the pilot (the first trial run): its median input and output tokens, with their range, priced at the model's $/MTok rates. Present the total with a low-to-high range and an expected duration in minutes, and write out the formula so that its assumptions can be inspected.